Knowing when to step in, recognizing that a job is finished, and making a decision while the requester is away all depend on understanding the work. A person who assigns Claude a full task or an ongoing responsibility in a workspace channel should write with those three needs in mind, because larger jobs benefit from a different kind of instruction than a single question. The four-step routine for this in Claude Tag starts with picking the work, continues with writing the request and letting Claude work, and ends with reviewing the result.